A payer analyst wants diagnoses and medications pulled from notes. Her team has a diagnosis-code lookup set up but nothing yet for drug terminology, and she asks whether she must wait. The clinical-note-extract skill in Anthropic's experimental Claude for Healthcare plugin lists as prerequisites the connectors for whatever code systems the schema names, such as ICD-10, HCPCS, NPI Registry, or a terminology server for SNOMED/RxNorm/LOINC. A missing connector does not block extraction, however. The affected fields stay marked `unvalidated`, and the completion report names the systems that lacked a connector. If her schema names ICD-10 and RxNorm and only ICD-10 is connected, the RxNorm fields are still extracted, remain `unvalidated`, and the report tells her which system was missing.